**An unset `${user_config.*}` option in a plugin's MCP server URL (Claude Code)**

A Claude Code plugin can build the URL of its bundled MCP server from a `${user_config.*}` option, and that option needs a value. Running `/plugin configure <plugin>` at the Claude Code prompt is how you provide it. While the option has no value, the **Errors** tab in `/plugin` lists `Invalid MCP server config for "<server>"` followed by the error `URL is unset or invalid`.